**Changing Claude tracing behavior from Rust**

A Rust application that uses the Anthropic SDK with OpenTelemetry starts with spans on, no prompts or responses recorded, and 0.75 MB of content allowed per span. Recording content is a matter of `Traces::content_mode()`, and the size limit belongs to `Traces::max_content_bytes()`. For sending spans to a particular tracer provider (the object that creates them), use `OpenTelemetry::tracer_provider()`. Stopping trace context and baggage headers goes through `OpenTelemetry::propagation()`. Calls join one conversation with `.conversation_id()`, whose value is always exported and must exclude personal data and secrets. Silencing a client's spans takes `.open_telemetry(false)`.